The single-cell-rna-qc skill, used for quality control of single-cell RNA-seq data, is installed in Claude Code from its ZIP file. Download the ZIP, then unzip it on your own computer into a new folder named `single-cell-rna-qc` inside `~/.claude/skills/`. The skill's `SKILL.md` file should end up at this path:

```
~/.claude/skills/single-cell-rna-qc/SKILL.md
```